To save on hosting, a developer of a podcast transcript cleanup tool came up with a shortcut: he launches his own worker process inside the agent's network-restricted cloud sandbox, so that he has no separate machine to maintain.

That arrangement runs into a rule in Claude Managed Agents (beta). The Claude API rejects some calls that come from cloud sandboxes with `limited` networking, and running a self-hosted worker inside the sandbox is one of the affected cases. The restrictions take hold when `allowed_hosts` lets sandbox code reach `api.anthropic.com` and that code calls the Claude API.

Restricted calls keep working when they are moved out of the sandbox, so he should run the worker outside it. A worker that runs fine now is still worth moving, because the API accepts many of the restricted calls before December 14, 2026.